# Worked example: a Kanban board that runs Claude Managed Agents sessions

A team builds a Kanban board on top of Claude Managed Agents, Anthropic's suite of APIs for hosted agents. Dragging a ticket into the "in progress" column starts a session, meaning one individual run of an agent. The ticket in this example reads "optimize website performance."

**Setup.** The team's back end creates the session. The session points to an environment, a sandbox that the team configured with Lighthouse and Puppeteer pre-installed. The team's GitHub repository is mounted into the session's container, so Claude has both the codebase and the tools.

**Definition of done.** The team uses outcomes, the Managed Agents building block made of rubrics and graders. This rubric has three criteria:

- Lighthouse score above 90
- No render-blocking resources
- All images lazy loaded

**The work.** Claude runs the audit and then compresses images, inlines CSS and defers scripts. Each tool call streams back to the board in real time through the event stream, which lets the team watch the work as it happens.

**Grading.** A separate grader, running in its own context window, evaluates the output against the three criteria. Claude reads the grader's feedback, fixes what it missed and resubmits. In a demo of this setup, that cycle took the Lighthouse score up to 96.

**A second ticket.** A teammate can drag another ticket over while the first is still running. The result is two sessions in two containers, working on two separate tasks in parallel.